The end-to-end evaluation in the Claude Cookbook's retrieval augmented generation (RAG) guide (July 2, 2024) runs through 100 questions and reports running accuracy along the way with lines such as this:

```text
Processed 40/100 questions. Current Accuracy: 0.6750
```

Each question took roughly 5 to 6 seconds in the recorded run, which used Claude 3 Haiku for generation and Claude 3.5 Sonnet as judge, so the whole evaluation lasts several minutes. Running it in full may hit rate limits depending on usage tier, and current models will give different absolute values.